A computer-operating agent on Amazon Bedrock that starts failing after a move to Claude Haiku 5.5 may still be requesting `computer_20250124`, which this model answers with an error. On that platform the developer can switch to `computer_20251124` or to the general replacement, `computer_toolset_20260801`. Separately, Claude Haiku 5.5 gains a capability over Claude Haiku 4.5 that forces no changes to existing integrations: the browser use tool.